Starting an embedded Zoom meeting at a chosen video size, such as a width of 1000 and a height of 600, is handled at initialization. The call to `client.init()` names the container element through `zoomAppRoot` and nests the dimensions under `customize`, then `video`, then `viewSizes`:

```javascript
await client.init({
  zoomAppRoot: element,
  customize: { video: { viewSizes: { default: { width: 1000, height: 600 } } } }
});
```

In Zoom Meeting SDK Web Component View, the full path of this setting is `customize.video.viewSizes.default`.